**Finished Claude threads keep showing up in my digest. How do I flag one as done?**

React with ✅ to any thread you consider done, then tell your digest routine to skip threads marked that way. Both steps are needed in Claude Tag, the Slack version of Claude: the reaction is your marker, and the instruction is what tells the routine to leave those threads out. A routine is standing work you set up in the channel where it should post. Marking closed threads is one of three conventions for keeping your review queue manageable when Claude is running many threads, along with using one channel per project and batching your reviews.